**Q: Our developers live in the AWS CLI. Can Claude Desktop on 3P use an AWS profile for Amazon Bedrock, and what happens when the session runs out?**

A: Yes, that is the named profile approach, set with `inferenceBedrockProfile`. It fits developers who already use the AWS CLI, and it gives you per-user identity in CloudTrail.

It does carry per-device prerequisites: each machine needs AWS CLI v2 and a pushed `~/.aws/config` file. IT can distribute that AWS config file directly.

When the session expires, Claude Desktop on 3P runs the login command on the user's behalf:

```
aws sso login
```

For users who have no AWS tooling, in-app AWS sign-in (the `inferenceBedrockSso*` keys) also provides per-user CloudTrail identity and has no per-device prerequisite.